**Q: I've built my own pruning loop for stale tool output before. Does the Claude API have a built-in version, and what do I reference to turn it on?**

Yes. It is called tool-result clearing and is part of context editing. Its identifier is `clear_tool_uses_20250919`, and as of March 2026 it requires the beta header `context-management-2025-06-27`. The dates in those two strings differ, so copy each exactly rather than deriving one from the other. Clearing is triggered server-side by a token threshold, so you do not need your own loop to decide when to prune. When it runs, old `tool_result` blocks become short placeholders while the `tool_use` records stay in the history.